**Connecting CopilotKit threads to managed sessions**

A CopilotKit app that talks to a hosted agent needs each chat thread tied to its own running agent instance, with replies arriving one token at a time. The AG-UI adapter for Claude Managed Agents (beta) does both jobs. To see it in use, along with custom tools that draw interactive charts inside the conversation, look at the personal finance assistant that Anthropic publishes as the CopilotKit (AG-UI) quickstart. Its path is `managed-agents/copilot-kit-ag-ui` in `anthropics/claude-quickstarts`.